Every quarter, the communications officer at an animal shelter builds a new newsletter, and she wants her chosen pictures grouped by issue. Some groups need new images, some need a weak image removed, and last year's groups can be thrown out entirely. She wonders whether she can handle this grouping from Claude.

The Unsplash plugin for Claude, listed in the Claude marketplace as a way to find and use free HD images from Unsplash, includes six tools for managing collections, meaning groups of images. Two of them make a collection: `create_collection` and `create_collection_from_bookmarks`. For an existing collection there are `update_collection` and `delete_collection`. Individual items go in and come out through `add_asset_to_collection` and `delete_asset_from_collection`. For her routine, those names cover starting an issue's group, adjusting its contents and deleting old groups.